# One Matter from Opening to Archive in litigation-legal

This timeline follows a single dispute through the Litigation Counsel Plugin (`litigation-legal`), found in Anthropic's anthropics/claude-for-legal repository. In the commands, `[slug]` stands for the short name that identifies the matter.

**Opening.** Counsel runs `/litigation-legal:matter-intake`. The uniform intake writes `matters/[slug]/` and appends to `_log.yaml`, the plugin's log of matters.

**Issuing a hold.** The legal hold command takes one of four flags:

```
/litigation-legal:legal-hold [slug] [--issue/--refresh/--release/--status]
```

Using `--issue` issues the hold, and the other flags refresh, release or report on holds. The command writes a `.docx` and updates the log.

**Building the facts.** `/litigation-legal:chronology [slug]` builds a chronology from declared document sources and uploads, or updates an existing one. Entries are tagged by significance according to the matter theory.

**Charting the elements.** `/litigation-legal:claim-chart` builds or reviews an element chart and detects gaps. In a patent dispute this is a claim chart for infringement, invalidity or review. In other disputes it is a civil element chart for any cause of action or defense.

**Recording developments.** When something happens, `/litigation-legal:matter-update [slug]` adds a dated event to the matter's history and refreshes `last_updated` in the log.

**Preparing for a call.** Ahead of a conversation with the GC (general counsel) or outside counsel, `/litigation-legal:matter-briefing [slug]` produces a deep, read-ready briefing on that one matter. For the wider picture, `/litigation-legal:portfolio-status` rolls up risk distribution, upcoming deadlines and stale matters.

**Closing.** `/litigation-legal:matter-close [slug]` archives the matter out of the active portfolio. The matter is retained and not deleted.